An engineering manager at a virtual events startup has to pick one way of counting call usage. One engineer wants to query Zoom for session data, and another wants to tally joins and leaves as they occur. She cares most about getting numbers she can trust.

The minutes-calculation guide in the Zoom plugin for Claude (`anthropics/knowledge-work-plugins`) recommends the first approach for Zoom Video SDK. Its Method 1 is the Session Quality API, marked "Recommended" and described as the "most accurate method using Zoom's built-in analytics." The sample code for it calls endpoints under `https://api.zoom.us/v2/videosdk/sessions` to read session details and each participant's join and leave times.

The second engineer's idea is the guide's Method 2, real-time webhook tracking, which follows usage as sessions happen by handling events such as `session.started` and `session.ended`. For accuracy, the guide's choice is Method 1.